How does a Keycloak realm require that what it receives from a self-hosted Claude Managed Agents deployment is really a workload authorization grant? It demands a claim found only in grants, `platform`, with the value `managed_agents`. Two Keycloak objects put the rule in force. A client policy names the deployment's provider in its `identity-provider-alias` condition and applies a client profile. The profile does the enforcing through an executor called `jwt-claim-enforcer`.